**Could a session attach to the runner process? They share a user.**

*I'm hardening hosts for self-hosted Claude Code runners behind the Agent Proxy, on VMs and on Kubernetes.*

A session does run as the runner's user, so close that path with a kernel setting. Set `kernel.yama.ptrace_scope` to 1 or more on runner hosts, and a session can't trace the runner. The setting belongs on the VM or on the Kubernetes node, in its image or its startup configuration.

Check whether the file `/proc/sys/kernel/yama/ptrace_scope` exists on the host. If it's missing, switch to a kernel that enables Yama. This is one of the requirements for runners that use the self-hosted Agent Proxy, which is in public beta.